Someone who would rather edit a configuration file than run `claude mcp add` can still connect Claude Code to Linear. The Claude Code ROI guide, from the anthropics/claude-code-monitoring-guide repository, shows the server declared directly: `npx` as the command, three arguments ending in `https://mcp.linear.app/sse`, and `stdio` as the type. This declaration goes under `mcpServers` in `.claude.json`:

```json
{
  "mcpServers": {
    "linear": {
      "type": "stdio", 
      "command": "npx",
      "args": ["-y", "mcp-remote", "https://mcp.linear.app/sse"]
    }
  }
}
```